**Why the Managed Agents event loop in Go has a name**

Go programs that stream a Claude Managed Agents session nest a `switch` inside a `for`. The outer loop pulls events from the stream that `client.Beta.Sessions.Events.StreamEvents` returned. The inner type switch on `current.AsAny()` sorts each event by its concrete type. The decision to stop is made inside the switch, but the thing that must stop is the loop around it.

A bare `break` in a Go `switch` case leaves only the switch. For this reason the loop gets a label, `events:`, placed just before `for stream.Next()`, and the exit cases use `break events`.

```go
events:
for stream.Next() {
    current := stream.Current()
    switch event := current.AsAny().(type) {
    case anthropic.BetaManagedAgentsSessionStatusIdleEvent:
        if event.StopReason.Type != "requires_action" {
            break events
        }
    case anthropic.BetaManagedAgentsSessionStatusTerminatedEvent:
        break events
    }
}
```

Two cases reach the labeled break, and they differ in how strict they are.

The terminated case is unconditional. When `anthropic.BetaManagedAgentsSessionStatusTerminatedEvent` appears, the loop exits without inspecting any field.

The idle case depends on the reason for idling. Within that case the variable `event` has the type `anthropic.BetaManagedAgentsSessionStatusIdleEvent`, which makes `event.StopReason.Type` readable. A value of `requires_action` says that the session is waiting on the developer's code. Leaving at that moment would stop reading from a session that still needs a response, so the `if` skips the break and the loop asks for the next event. Any other stop reason lets the loop finish.

The fragment shows the exit logic alone. Cases for agent messages, tool use and errors belong in the same switch, and paused tool calls are answered before it.